A finance lead at a software company has already committed to a level of spending with Anthropic. Now several teams are asking for products made by other vendors that run on Claude, and she wonders whether any of that commitment can go toward them.

Through Claude Marketplace, it can, in part. Anthropic's announcement says customers can use a portion of their committed Anthropic spend on agents and products from companies like CrowdStrike, Cursor, Harvey, and Snowflake. Two limits matter for her planning. The allowance is a portion of the commitment, not all of it. It also applies to agents and products, one of the three categories in Claude Marketplace alongside connectors and plugins and service partners. The four companies are named as examples, so she should check Claude Marketplace for the specific vendors her teams want.